Two developers compare tracing complaints. One runs a code-review bot that loads entire repositories, and her traces keep losing the start of each prompt. The other runs a travel planner, and his company proxy refuses the larger trace uploads.

Both need to adjust the span content limit in OpenTelemetry tracing for the Claude API. With Full content mode, a span (one step in a trace) holds up to 0.75 MB of content by default.

If her observability platform accepts larger payloads, she should raise or remove the limit so that long prompts and responses stay whole. A full 1M-token context window takes about 4 MB. He should go the other way: when the platform, or a proxy in front of it, rejects large requests, the limit should come down.

The setting is `traces.max_content_bytes` in the Anthropic SDK, or **Maximum content size in MB** in the Console.